A podcast network uses an agent to turn transcripts into show notes. Lengthy write-ups fail and brief ones succeed. The developer never disabled anything, so she assumes that answers arrive bit by bit and starts looking at buffering in the relay that carries model calls.

Her server runs self-hosted Claude Managed Agents with the `gateway` provider and the `bedrock-invoke` format. For two formats, `bedrock-invoke` and `vertex-raw-predict`, the `gateway` provider's `streaming` setting is off by default. Since she left `inference.gateway.streaming` alone, her replies aren't streaming.

That detail decides the repair. Turning off buffering is the fix for streamed replies. For replies that don't stream, the fix is to raise the read timeouts of the model gateway (the relay) and its proxies so that they match `limits.model_call_timeout`, which is 20 minutes unless changed.